Access Transparency is not a log of what a customer's own organization does. Its subject is human access to covered content by Anthropic personnel, reported as `anthropic_access` activities. The organization's API calls, admin actions and Compliance API reads are outside that scope, and the standard event types of the Compliance API Activity Feed cover them. Both kinds of activity are read from the same feed.